**Devin Desktop in Claude Code**

Devin Desktop is the name that Claude Code uses for the editor it previously listed as Windsurf. Version 2.1.162, released on June 3, 2026, made the rename to follow the editor's rebrand. Three places were updated with the new name: the `/ide` menu, the `/terminal-setup` command and the `/scroll-speed` command.